**Q: What goes after `--config` for the Claude Enterprise MCP tunnel client's `doctor` command? Same file everywhere?**

The file differs between the two deployment types. `doctor` shows how the tunnel client connects to Anthropic, and its form is `/tunnel-client doctor --config <path>`.

Helm installs use `/etc/tunnel-client/config/tunnel-client-config.yaml`, and the command runs in a pod's `tunnel-client` container. Replace `<pod>` with the pod's name, and replace `mcp-tunnel` if your install has another name:

```bash
kubectl -n mcp-tunnel exec <pod> -c tunnel-client -- \
  /tunnel-client doctor --config /etc/tunnel-client/config/tunnel-client-config.yaml
```

Docker Compose installs use the shorter `/etc/tunnel-client/config.yaml`. Run this one from the deployment directory:

```bash
docker compose exec tunnel-client /tunnel-client doctor --config /etc/tunnel-client/config.yaml
```